# How to manage invites, users and workspace members with the Anthropic Rust SDK

Three accessors under `client.organization()` in the Anthropic Rust SDK deal with people. Every result type below is what you get by awaiting the call.

**1. Handle invites with `invites()`.** Call `create(InviteCreateParams)` to send `POST /v1/organizations/invites`, and `retrieve(InviteRetrieveParams)` to send `GET /v1/organizations/invites/{invite_id}`; each gives an `OrganizationInvite`. See them all with `list(InviteListParams)`, a `GET /v1/organizations/invites` that gives `Page<OrganizationInvite>`. Drop one with `delete(InviteDeleteParams)`, a `DELETE /v1/organizations/invites/{invite_id}` that gives `InviteDeleteResponse`. Invites have no `update` method.

**2. Look after organization users with `users()`.** This accessor has no `create`. Use `list(UserListParams)` for `GET /v1/organizations/users`, which gives `Page<OrganizationUser>`. At `/v1/organizations/users/{user_id}`, `retrieve(UserRetrieveParams)` sends `GET` and `update(UserUpdateParams)` sends `POST`, both giving `OrganizationUser`, while `remove(UserRemoveParams)` sends `DELETE` and gives `UserRemoveResponse`.

**3. Put someone in a workspace with `workspaces().members()`.** The method is `add(MemberAddParams)`, which sends `POST /v1/organizations/workspaces/{workspace_id}/members` and gives a `WorkspaceMember`. Check the roster with `list(MemberListParams)`, a `GET` on that same path giving `Page<WorkspaceMember>`.

```rust
// params is a MemberAddParams; awaiting returns WorkspaceMember
client.organization().workspaces().members().add(params).await
```

**4. Work on a single member.** One membership is addressed by two IDs, at `/v1/organizations/workspaces/{workspace_id}/members/{user_id}`. Read it with `retrieve(MemberRetrieveParams)` (`GET`) or change it with `update(MemberUpdateParams)` (`POST`); both give `WorkspaceMember`. End it with `remove(MemberRemoveParams)` (`DELETE`), which gives `MemberRemoveResponse`.